`BetaManagedAgentsAWSAgentCoreGatewayMCPServerParams` specifies an MCP server connection through a gateway in the beta Claude Managed Agents API for Amazon Bedrock. The same connection appears in API responses as `BetaManagedAgentsAWSAgentCoreGatewayMCPServer`. Each of the two is the only member of a more general gateway MCP server type, one for parameters and one for responses.

```
BetaManagedAgentsGatewayMCPServerParams = BetaManagedAgentsAWSAgentCoreGatewayMCPServerParams
BetaManagedAgentsGatewayMCPServer = BetaManagedAgentsAWSAgentCoreGatewayMCPServer
```